"Design now, wire later" is the approach that Anthropic's launch-your-agent Claude Code skill takes to connectors that can't be wired yet. The skill tells Claude to avoid two mistakes: dropping the capability and pretending it exists. The instruction is to "Mock it, visibly". With a visible mock, v0, the first version of the founder's agent on Claude Managed Agents, already behaves as if the connector were there, and the later version is a swap rather than a redesign.